Nothing on Anthropic's side can expire or purge the copy of a conversation that sits in your own infrastructure. If your self-hosted worker for Claude Managed Agents, currently in beta, saves conversation content or tool outputs, how long they stay is decided by you, and so is any redaction or deletion. The cutoff is delivery: content that has reached the worker is beyond Anthropic's data lifecycle controls, which is why enforcing data retention in your environment is something Anthropic cannot do.